**List project attachments returns one page per call**

List project attachments in the Claude Compliance API gives Claude Enterprise organizations a single page of a claude.ai project's attachments for each request. The key needs `read:compliance_user_data`.

```bash
curl --fail-with-body -sS -G \
  "https://api.anthropic.com/v1/compliance/apps/projects/{project_id}/attachments" \
  -H "x-api-key: $ANTHROPIC_COMPLIANCE_ACCESS_KEY" \
  -H "anthropic-version: 2026-10-21"
```

To continue, send the response's opaque `next_page` token as the `page` query parameter, and repeat until `has_more` is `false`. A page can be short or empty while `has_more` is still `true`. A last page shows `"has_more": false` and `"next_page": null`.